**Skills that only the user can invoke**

Some skills in Claude Code are open to invocation by the person at the keyboard and closed to invocation by Claude. For a skill like this, asking Claude to run it does not start it, and typing its slash command at the prompt does. Claude Code signals the situation with `Claude couldn't run /<name>. It runs only when you type it at the prompt.`, where `<name>` identifies the skill.